Get project details, a Compliance API endpoint for Claude Enterprise organizations, returns a project's tags in a `tags` object that maps each tag key to its current value. List projects doesn't return tags. The object is never `null`. It is `{}` in cases such as a deleted project or an organization that isn't eligible for tags. If the API can't read the tags, the request returns a 503 error.